Marta administers Claude for a logistics company whose staff talk to it in Slack. She wants to change its behavior for one connected Slack workspace from a script.

The Claude API has a beta endpoint for this job, Update Slack Workspace, which changes the Claude Tag settings that a Slack workspace stores. It is called with `POST`, and the workspace's identifier goes at the end of the path:

```
POST /v1/organizations/claude_tag/slack_workspaces/{id}
```

Her script sends a JSON body whose `settings` object names the changes, for example `{"settings": {"enabled": true}}`. The update is partial, so any setting she omits stays as it was. When the call succeeds, she receives the workspace back as a `BetaClaudeTagSlackWorkspace` object.